**Why Claude may show hook text to you instead of using it**

Sometimes Claude points out text from a Claude Code hook to the user rather than absorbing it as background. One cause is phrasing: text that looks like a system command arriving out of band can set off Claude's prompt-injection defenses. Stating facts, for example "The deployment target is production", makes the text come across as information about the project. This wording advice applies to whatever a hook places in `additionalContext`.